Reviewing a request, a manufacturing engineer named Samir notices two things. The drawing's title block shows no revision, and the buyer's email says "engineering may open up the bore in the next rev."

The intake form contract of Anthropic's claude-for-manufacturing plugin puts both on the missing register (`missing_register`), the list of things never stated, when they are absent or in doubt.

A drawing with no revision goes there because the quote has to say which revision it is priced to, and nobody can. A change the customer mentions as pending is recorded as a risk to the revision being quoted, with the customer's own words cited as its origin. The contract's reason is that a quote priced to a revision about to be replaced is priced to the wrong part.